**Q: We use Anthropic's HIPAA-ready services under a BAA. I take it Claude Fable 5.2 is automatically included, since it's generally available?**

Don't assume so. For organizations using Anthropic's HIPAA-ready services under a Business Associate Agreement (BAA), whether a Covered Model can be accessed as an Eligible Service depends on the configuration. Claude Fable 5.2 is a Covered Model, one of the models that Anthropic has designated for additional safeguards, so this condition applies to it.

The Claude Help Center article "Covered Models under Anthropic's BAA" (https://support.claude.com/en/articles/15455031) states which configurations can access Covered Models as Eligible Services. Compare your setup with it before using Claude Fable 5.2 or another Covered Model under your BAA.